An online furniture shop calls Claude in an overnight loop to write thousands of product descriptions. The developer would rather hand over all the requests at once and collect the results later, and he asks whether that changes what Anthropic keeps.

It does. Batch processing on the Claude API (`/v1/messages/batches`) runs asynchronously, so storage is required, with 29-day retention. Batch processing is therefore eligible for neither HIPAA readiness nor zero data retention (ZDR), whether Legacy ZDR or Enterprise Frontier Safeguards ZDR (EFS ZDR, in beta). Standard calls to `/v1/messages`, as in his loop, are eligible for both.

Availability can differ as well: under EFS ZDR, or with Anthropic Human Review off, the Batch API refuses new batches for some organizations. Where a batch is accepted under a ZDR arrangement, its data falls outside that arrangement and follows the 29-day retention.